Over one quarter, a bakery chain's operations developer gets four requests about Claude in Slack. All shop channels need the same supplier tools. The onboarding pipeline should hand new teams their tools without manual steps. A closed shop's channel should lose what it was given. The guidance that goes with the ordering tools is out of date.

These match the four situations that Claude Tag Bundles are for. A Bundle is a named set of access, with optional instructions for Claude, managed through the Claude Tag API (beta, Claude Enterprise organizations only). Attaching one Bundle to several channels, or to the workspace, gives Claude the same access in each. A pipeline can grant teams their tools by attaching Bundles through the API. Detaching takes back access that a channel or workspace was given. Updating a Bundle's instructions changes the guidance for that set of tools.